**Q: Can I use my office landline or a calling-app number for Claude's sign-in codes?**

Neither will work. Two-step verification by text message, which has Claude text you a six-digit code at sign-in, needs a mobile number from a supported location that can receive text messages. Landlines are ruled out, and so are numbers created with a calling app.

Pick a number you expect to keep. If you later can't receive texts at it, you won't be able to sign in to your Claude account, and Anthropic's Support team can't turn off two-step verification for you.